An OAuth app for a karaoke-venue playlist assistant was registered last week with little more than a name. The developer now opens an editor to write the part where venues agree to cover their own Claude API usage.

That part is the link-and-bill flow of Linked billing, in Claude Platform OAuth (a Beta Service), and the app has to be set up for it first. Three things must be configured:

1. Client authentication for the app.
2. An operator service account, the developer's own account that the back end uses to send billed requests.
3. A default workspace.

All three are required, so having one or two isn't enough to start. Trying the flow also calls for a test customer (a second Claude organization of the developer's) and a test user to approve for it.